A community forum for vintage-motorcycle owners, written in PHP, is gaining a button that has Claude summarize long repair threads. The site's administrator wants each summary request recorded from launch day, without writing a logging table by hand.

OpenTelemetry tracing in the Anthropic PHP SDK covers it. The SDK can emit a span, the record of one operation in a trace, for each request it sends, and the application's OpenTelemetry exporter passes the spans on. Composer installs the SDK package together with Guzzle at `^7`:

```bash
composer require "anthropic-ai/sdk" "guzzlehttp/guzzle:^7"
```

The forum doesn't use the OpenTelemetry SDK yet, so a second command installs it with a console exporter, which prints spans for a first look:

```bash
composer require open-telemetry/sdk
```

A PHP application that already uses the OpenTelemetry SDK skips this second command.